A freight-quoting agent sends Claude a long fixed set of carrier rules, then loops through lookups that lengthen the history at every step. Its developer wants both parts reused cheaply and is unsure whether one setting covers them.

On the Claude API, the robust prompt caching design for agent loops uses two mechanisms together. An explicit `cache_control` marker, which is a breakpoint set on one content block, goes on the last block of the static system prefix. A top-level `cache_control` field turns on automatic caching, which follows the growing conversation tail.

```json
{
  "cache_control": {"type": "ephemeral"},
  "system": [
    {"type": "text", "text": "<carrier rules>", "cache_control": {"type": "ephemeral"}}
  ]
}
```

The marker secures a read point for the carrier rules, and the automatic breakpoint advances as steps accumulate. The automatic half works only where automatic caching is available. Elsewhere the top-level field is rejected, so explicit markers must do the whole job.